**Headers of the Claude API's count_tokens endpoint**

`anthropic-version`, `anthropic-user-profile-id`, and `anthropic-workspace-id` are the three header parameters listed for `POST /v1/messages/count_tokens`, the Claude API endpoint that counts the tokens in a Message without creating it. Each one takes a string value, and each one is optional. In a curl command, a header is passed with the `-H` flag, as in this line, which sets the first of the three:

```bash
-H 'anthropic-version: 2026-10-21'
```